"Make it better" is what a museum studies student is about to type after seeing the deck and notes that Claude drafted from his archive research. He knows the opening drags and the palette is too bright, but he hasn't said so.

When presentation output in Claude.ai isn't quite right, the approach is to work iteratively and be specific about what to change. Based on that feedback, Claude can regenerate sections, adjust color schemes or restructure content. He rewrites his message accordingly: "Regenerate the introduction so that it reaches the research question sooner, switch to a muted color scheme, and move the methods section after the first finding." Each instruction names a part of the presentation and the change that he wants, and he can repeat the process on the next version.